**Is Claude Sonnet 4.6 being removed everywhere? I use it through the API and in Claude Code, and my company has a Team plan.**

No, none of those three are affected. Anthropic's claude.com changelog entry of November 24, 2026, labeled "Deprecated", announced that Claude Sonnet 4.6 would leave the model selector on December 8, 2026. That covers chat and Claude Cowork on the Free, Pro, Max, and Ultra plans, including in Claude Desktop and Claude Mobile. The same entry states that Claude Code, Team and Enterprise plans, and the Claude API aren't part of this change. The December 8 date matters to someone chatting or using Cowork on one of those four plans, not to the setups you listed.